# Glossary: Terms in a Federated `ant apply` Job

`ant apply` (`ant` CLI 1.30.0 or later) creates and updates Claude API resources, such as agents and deployments, from files. These terms come up when it runs in GitHub Actions.

**Lockfile.** `claude-lock.json` records each resource's ID plus the organization and workspace the resources live in. The command finds it by searching upward from the current directory, and `--lock-file <path>` replaces that search with a file you name. Each organization or workspace needs its own lockfile, because one that disagrees with your credentials is refused.

**Workload Identity Federation.** This is the recommended CI authentication, used instead of a stored API key. The identity has to reach the organization and workspace in the lockfile, and `ant apply` refuses credentials that resolve elsewhere.

**Federation rule.** You create it in advance and pass its ID as `ANTHROPIC_FEDERATION_RULE_ID: fdrl_...`. Enable it for the lockfile's workspace alone, and the token exchange needs no workspace ID.

**Service account.** It is also created in advance and appears as `ANTHROPIC_SERVICE_ACCOUNT_ID: svac_...`, beside the organization UUID in `ANTHROPIC_ORGANIZATION_ID`.

**Identity token file.** `ANTHROPIC_IDENTITY_TOKEN_FILE: /tmp/gha-jwt` is the path where the job saves its GitHub OIDC token. With the `id-token: write` permission, a step ahead of the apply fills it:

```bash
curl -fsS -H "Authorization: Bearer $ACTIONS_ID_TOKEN_REQUEST_TOKEN" \
  "$ACTIONS_ID_TOKEN_REQUEST_URL&audience=https://api.anthropic.com" \
  | jq -r .value > "$ANTHROPIC_IDENTITY_TOKEN_FILE"
```

**`sub` claim.** This is the subject inside that token. A job with `environment: agents-prod` receives `repo:<owner>/<repo>:environment:agents-prod`.

**`subject_prefix`.** The federation rule field that must match the `sub` value above.

**Protected environment.** In GitHub, `agents-prod` should have required reviewers and be limited to `main`.